To unblock a host in a Claude Code cloud environment you own, add its domain to **Allowed domains**, with each domain on its own line and **Network access** set to **Limited**. Checking **Allow package managers** permits the default allowlist alongside your domains, while choosing **Full** gives unrestricted access. After **Save changes**, the new allowlist applies to the next run. If your organization has the unified HIPAA configuration applied, this procedure isn't for you; that configuration has its own for network access. These controls are in the **Edit cloud environment** dialog, reached from the environment selector or a cloud scheduled task's form.